**My async tool failed. To be thorough, should I send both `is_error` and `status: "failed"` on the result?**

Send only one of them. On the Claude Messages API, a `tool_result` block can't have both `status` and `is_error`. The `status` field is how async tools report a call's state, such as `"running"` for a slow call that you answered early or `"failed"` for an error. A failed result in Python looks like this:

```python
{"type": "tool_result", "tool_use_id": tool_use_id, "content": "Missing input: package", "status": "failed"}
```

Check your SDK helpers too, since one may set `is_error` for you, as the Rust SDK's `error_result()` does. In that case, skip the helper and construct the `tool_result` block yourself.